Two software developers share an office, and both have Max plans. One had let Claude operate her Mac before; the other never had. They ask whether either of them needs to change a setting so that Claude can work in apps while they code in another window.

The answer differs. When Background mode for computer use launched in beta on September 2, 2026, people who already used computer use on macOS 15 or later were moved to Background mode. The first developer, if her Mac runs macOS 15 or later, has already been switched. The second turns it on himself in the Claude Desktop app under Settings > General > Computer use. Background mode is available on Pro and Max plans.